**The MCP client**

A client in the Model Context Protocol (MCP), specification version `2026-07-28`, is created by the host application and communicates with exactly one server. The relationship is 1:1, so a host that uses several servers creates and manages several clients. Each client routes protocol messages in both directions, manages subscriptions and notifications, and maintains the security boundaries between servers.